Reading a live shell's stdout until it closes would never finish, since the bash process stays up between commands and its pipe sends no end-of-file. Code that runs commands for the Claude API bash tool needs a different signal of completion. In Anthropic's Python example, every command is followed by an `echo` of `__CLAUDE_BASH_DONE_` joined with a fresh `uuid.uuid4().hex`:

```python
sentinel = f"__CLAUDE_BASH_DONE_{uuid.uuid4().hex}__"  # unique for each call
self.process.stdin.write(f"{command}\necho {sentinel}\n")
```

Output lines are collected until one of them contains that string. This per-call marker is called the sentinel.